**Our specs are in Google Drive, our tickets are in Jira, and half the context is in Slack. Can Claude Code reach any of that, or does it only see my code?**

It can reach them through the Model Context Protocol, usually shortened to MCP. MCP is an open standard for connecting AI tools to external data sources, and Claude Code supports it.

With MCP in place, Claude Code can read the design docs you keep in Google Drive, update tickets in Jira, and pull data from Slack. You aren't limited to those services, because MCP also lets Claude Code use custom tooling of your own.